Quarterly revenue often sits scattered across several PowerPoint board decks. Getting those numbers into one analysis does not require preparing the files first, because Claude Cowork extracts them directly from the decks. The user points Claude at the folder and states which figures and periods are wanted, for example "Pull our revenue figures" from the Q1-Q4 2025 board decks, and Claude reads the decks as they are.